Eight trends are what Anthropic expects to define agentic coding during 2026, and the company credits its own work with customers as the inspiration for picking them out. Anthropic set these forecasts down in a guide on its claude.com site, which carries the title 2026 Agentic Coding Trends Report.